Amara tests software for a language-learning startup. Her script prints Claude's answers to the terminal, and her scores live in a separate spreadsheet, so she often loses track of which answer and score belong to which question.

The `run_test_case` function in the Python evaluation pipeline from the Claude Academy course "Claude with Amazon Bedrock" keeps the three together. It calls `run_prompt`, the function that merges a test case into the prompt template and returns Claude's reply. Then it grades the result and returns one dictionary:

```python
def run_test_case(test_case):
    output = run_prompt(test_case)
    # TODO - Grading
    score = 10
    return {"output": output, "test_case": test_case, "score": score}
```

The key `output` holds Claude's reply, `test_case` holds the original case, and `score` holds the grade. At this stage the 10 is a hardcoded placeholder, and Amara still has to write real grading logic where the TODO comment sits.